An additional `cache_control` breakpoint is the safeguard in Claude prompt caching for conversations that grow in large steps. The lookback window finds only entries that earlier requests wrote, and it misses the last write once the breakpoint has moved 20 or more blocks past it. The second breakpoint should sit closer to that position, and it should be there from the start, so that a write accumulates at that spot before a request depends on it.